**Allocating a shared Claude bill among subsidiaries (Python)**

Dividing spend among linked child organizations requires rows per child instead of the default sum, which only a parent organization's key can request from the beta Usage and Cost Analytics API. That key can also confine a report to chosen children with `organization_ids[]`, where an ID outside the parent's children matches nothing. Amounts are in cents. In the Python SDK, the split comes from grouping by `organization_id`.

```python
import anthropic

client = anthropic.Anthropic()

rows = client.beta.organization.analytics.cost.list(
    starting_at="2026-09-01T00:00:00Z",
    ending_at="2026-10-01T00:00:00Z",
    group_by=["organization_id"],
    limit=100,
)

cents_by_org = {row.group.organization_id: row.cost.amount for row in rows}
```